**Q: Which Go SDK version has `claude-opus-5-6`? Also, is `schema_enforcement_failed` real?**

Version 2.26.0 of the Anthropic Go SDK (anthropic-sdk-go), dated 2026-12-21, added the models `claude-opus-5-6` and `claude-sonnet-5-6`. The same release added the `schema_enforcement_failed` stop reason and thinking titles (beta), so the value is a real one.

Support for that value came in two steps. The stop reason itself appeared in 2.26.0, and a day later version 2.27.0 (2026-12-22) added `schema_enforcement_failed` to the beta `stop_details` types. If your code needs it in `stop_details`, use 2.27.0 or later. That release also turned the beta `stop_details` into a union, so check its type before reading a refusal's fields.